At a shipping company, Claude has no way to search or fetch from the web, yet developers keep starting the built-in research workflow and filing tickets about it. The support lead has pinned a note telling people to ignore it.

Claude Desktop on 3P, the app running in third-party mode, lets an administrator remove it instead. The boolean key `disableBundledSkills`, shown as "Disable bundled skills and workflows" and available since version 1.15962.0, disables Claude Code's bundled skills and workflows, meaning deep-research and similar ones. It is meant for deployments where the WebFetch and WebSearch tools aren't available, which describes this company.

The administrator sets `disableBundledSkills` to `true` in the managed configuration. A neighboring key, `skillCreationEnabled`, would not help here: it governs skills that users create and upload, and it leaves bundled skills unaffected.